**Q: We've got a separate Bedrock application inference profile for each Opus version, and I'd love for developers to choose among them in Claude Code's `/model` picker. Can I list several ARNs in `ANTHROPIC_DEFAULT_OPUS_MODEL`?**

No. The `ANTHROPIC_DEFAULT_*_MODEL` environment variables set up a single inference profile for each model family, so `ANTHROPIC_DEFAULT_OPUS_MODEL` covers just one profile for Opus. When you want multiple versions from one family to show up in `/model`, each sent to its own application inference profile ARN on Amazon Bedrock, use the `modelOverrides` setting in your Claude Code settings file instead:

```json
{
  "modelOverrides": {
    "claude-opus-4-7": "arn:aws:bedrock:us-east-2:123456789012:application-inference-profile/opus-47-prod",
    "claude-opus-4-6": "arn:aws:bedrock:us-east-2:123456789012:application-inference-profile/opus-46-prod"
  }
}
```